**Asking "please continue" gives me a different document**

*I requested a 20,000-word guide from the Claude API and it ended halfway through a sentence. I don't want a rewrite. I want the remainder of that exact guide. Does the platform have something for this?*

It does: Resumable Messages, a beta feature enabled with the `resumption-2026-10-08` header. It lets a single assistant turn stretch across several requests. When the guide reaches its length limit, the API can pause the turn and give you a resumption token. A later request that carries the token lets Claude carry on from the stopping point, so what arrives is the rest of the same response and not a new attempt. The feature targets long responses, and a short one might not get a token.